An outputs folder, set during setup, is the prerequisite for sweeping for policy drift in the Privacy Counsel Plugin (`privacy-legal`) from Anthropic's claude-for-legal repository. With no folder configured, the sweep does not work. A team in that position can still ask about a proposed new practice through direct-query mode, which has no such requirement. Both the sweep and the direct query are modes of the `policy-monitor` skill.